**Q: If I tell Claude to "close the invoice" with the TRES Finance plugin, I assume it will adjust the transaction's fiat value automatically so the amounts line up. Is that how it works?**

That assumption is mistaken. The `tres-invoice-bill-matching` skill in the TRES Finance plugin for Claude Code tells Claude never to run `setManualFiatValue`, the mutation that aligns a sub-transaction's fiat value with the invoice or bill amount, without a clear yes. This holds even when your original request implied closing the invoice, because fiat alignment is a separate write and needs its own consent. You can say no to the alignment and the match between the transaction and the invoice or bill still proceeds. The consequence is that the invoice or bill may stay partially paid.